**Packaging a session ID and a new token for a repository update**

Three pieces of data change a mounted repository's token in Claude Managed Agents: the resource ID, the session ID and the replacement GitHub token. The Anthropic Java SDK splits them. The resource ID is given positionally as argument one of the beta `update` method, while the other two are set on a builder. That builder belongs to `ResourceUpdateParams`, imported as `com.anthropic.models.beta.sessions.resources.ResourceUpdateParams`.

```java
var update = ResourceUpdateParams.builder()
    .sessionId(session.id())
    .authorizationToken("ghp_your_new_github_token")
    .build();

client.beta().sessions().resources().update(repoResourceId, update);
```